A cash snapshot, flags on urgent invoices and a reminder of what is due that week are what an owner receives from the weekly routine described in an example setup session for Anthropic's Small Business plugin. The owner starts that routine by saying a trigger phrase, and Claude must state the phrase outright during onboarding to meet the pass criteria of the smb-onboard skill. The example uses the words "weekly check-in".